A city's open-data team is building an agent that answers questions about bus timetables, and a single `grep` across the schedule files can match tens of thousands of lines. The developer's plan is to wrap every search in a script that chops the results into pieces.

Claude Managed Agents makes that wrapper unnecessary. When a tool returns more than 100,000 characters (roughly 25,000 tokens), the platform automatically offloads the output to a file in the sandbox, the environment where the agent's file and shell tools work. What the agent receives is a truncated preview together with the path of that file. If the preview isn't enough to answer the question, the agent calls the built-in `read` tool on the path and gets the full content. No configuration is required to turn this on.